**Timeline: from startup to a preview frame in a Zoom Video SDK WinForms app**

The Zoom plugin's UI Integration Guide for Zoom Video SDK Windows (anthropics/knowledge-work-plugins repository) lays out how a C# WinForms app, its C++/CLI wrapper `ZoomSDKManager` and the native SDK cooperate to show camera video.

**Stage 1, C# layer.** The app calls `new ZoomSDKInterop()`, and that creates the C++/CLI `ZoomSDKManager`. It subscribes to events such as `SessionJoined`, `PreviewVideoReceived` and `RemoteVideoReceived`. After that come `Initialize()`, `JoinSession(...)` and finally `StartVideo()`, which starts the camera and the preview.

**Stage 2, C++/CLI layer.** The wrapper builds the native SDK object with `CreateZoomVideoSDKObj()`. It creates a native `VideoPreviewHandler` that keeps a `gcroot<ZoomSDKManager^>` reference to the managed wrapper, and it starts a Raw Data Pipe subscription, the rendering route in which the app draws frames itself.

**Stage 3, each frame.** `onRawDataFrameReceived(YUVRawDataI420* data)` runs. The handler recovers the wrapper through `static_cast<ZoomSDKManager^>` and proceeds only if both handler and data are non-null. It hands `GetYBuffer()`, `GetUBuffer()`, `GetVBuffer()`, `GetStreamWidth()` and `GetStreamHeight()` to `ConvertYUVToBitmap`, which converts YUV to RGB, and then calls `OnPreviewVideoReceived(bitmap)` to fire the managed `PreviewVideoReceived` event.

**Stage 4, UI thread.** The C# handler `OnPreviewVideo` must get the frame onto the UI thread. When `InvokeRequired` is true, it calls `BeginInvoke(new Action(() => OnPreviewVideo(sender, e)))` and returns. On the UI thread it runs `_selfVideoPanel.Image?.Dispose()` to release the previous image, then assigns `e.Frame` to the PictureBox's `Image`.